A puzzle-room designer gets long stretches of reasoning from Claude and wants follow-up turns to reuse them cheaply. His first attempt attaches a reuse marker to the reasoning part of the previous reply.

Prompt caching on the Claude API doesn't allow that: a thinking block, which holds Claude's reasoning, cannot be cached directly with `cache_control`. It can still be cached alongside other content when it appears in a previous assistant turn. He can mark a later cacheable block, or use automatic caching, where one top-level field puts the breakpoint on the last cacheable block. In Python, that argument to `client.messages.create` is:

```python
cache_control={"type": "ephemeral"}
```

His cost estimate must include this reasoning, because thinking blocks cached this way count as input tokens when they are read from the cache.